**I detached our S3 bucket from the last workspace, and the Admin API keeps reporting `draining`. I assumed that would clear once it finished. How long do I wait?**

Waiting won't change it. In Enterprise Frontier Safeguards (EFS, in beta), a customer-owned Amazon S3 bucket moves to `draining` after you detach it from its final workspace, and the status doesn't leave `draining` by itself.

Two actions on your side end it. You can attach the bucket to a workspace again, or you can delete its External Storage, which is the record Anthropic keeps of your bucket. If your goal is to retire the bucket, the External Storage delete is the route, and you should keep both the bucket and Anthropic's access to it until that delete finishes.